Drafting a new document on the basis of one's own precedents, producing a playbook, and putting questions to Claude are the uses that one Claude marketplace listing describes for people with a NetDocuments repository. That listing also says the organization's permissions and its governance policies are fully respected while users do this work. The plugin described there is NetDocuments, listed at claude.com/marketplace/plugins/netdocuments.